Claude's file creation feature comes with advice from Anthropic about where to begin. Its September 9, 2025 announcement recommends starting with straightforward tasks like data cleaning or simple reports. Users are advised to work up to complex projects like financial models once they are comfortable with how Claude handles files.